**Briefing: the limits of the `/demand-draft` skill**

Anthropic's claude-for-legal GitHub repository includes a litigation-legal plugin for in-house litigation counsel. Its `/demand-draft` skill produces a demand letter as a .docx file from a completed intake, and it names five things that it does not do.

**Sending.** The skill's role ends at drafting. Getting the letter to the counterparty is the user's act.

**Citation research.** A `[CITE:___]` marker, which holds the place of a legal authority, remains a placeholder. Authorities that the user provided in the intake are used, and everything else is left blank. The skill explains this in one line: "Inventing cites is malpractice exposure."

**Bypassing the pre-draft gate.** The gate is a set of checks run before drafting: privilege filter, admission risk, accord-and-satisfaction, FRE 408 posture, waiver scan, tone and factual accuracy. A `--skip-gate` argument exists, but even when it is passed, Claude is told to write in the draft file that the gate was skipped and why.

**Rewriting the intake.** A thin intake is not repaired at the drafting stage. The skill directs Claude to send the user back to `demand-intake`, on the ground that "The draft is only as good as what it reads from."

**Deciding materiality.** Materiality here is the question of whether the demand warrants a tracked matter. Claude is told to show the heuristic's result, a reason in one sentence and a default of yes or no. That default is an offer, and the answer that goes on record is the user's.